Yuki, a DevOps engineer, wrote a script intended to bring Claude Code to a halt whenever it plans a work item involving the production cluster. The script detects the item correctly and returns `continue: false`, yet Claude carries on as though nothing had happened.

This is expected for the event she chose. Her script is a `TaskCreated` hook, which runs when a task is being created via the `TaskCreate` tool. Claude Code ignores `continue: false` from this event, and Claude keeps working.

What a `TaskCreated` hook can do is refuse the task itself. Yuki can exit with code 2 and write the explanation to stderr, or return a block decision:

```json
{"decision": "block", "reason": "Tasks that touch the production cluster are not allowed here"}
```

Claude Code then deletes the task and passes her message to Claude as the tool's error.